A quality analyst at a phone carrier reviews how tickets get labeled. When a label looks wrong, she wants to see why it was chosen and what came second.

The sample ticket-classification prompt on Anthropic's customer support solutions page asks for that record. The model first reasons inside classification_analysis tags, then gives its final answer in classification tags:

```
<classification_analysis>
In this section, break down your thought process:
– Quote the most relevant parts of the ticket content.
– List each category and note how it relates to the ticket content.
– For each category, provide arguments for and against classifying the ticket into that category.
– Rank the top 3 most likely categories.
</classification_analysis>

<classification>
<category>Your chosen category goes here</category>
<reasoning>A concise summary of your reasoning for choosing this category</reasoning>
</classification>
```

She finds the quoted evidence and the top 3 ranking in the first block, and the chosen category with a concise summary in the second.